Mei manages purchasing for a restaurant group and uses several supplier sites that require a login. She works on a Windows laptop with Chrome, while her colleague uses Edge on a Mac. Both want Claude to reach those sites without a fresh sign-in every time.

The built-in browser in Claude Cowork, which Claude opens in Cowork's side panel for web tasks, offers two routes. A user can sign in once for every session, or import cookies from an existing browser to stay signed in. Cookie import depends on the platform: it covers Chrome, Edge and Firefox on macOS, and Firefox on Windows and Linux. The colleague's Edge on macOS qualifies. Chrome on Windows is not on that list, so Mei would either sign in once within Cowork's browser or import from Firefox.